**Q: Which Zoom Windows Meeting SDK binaries do I need to exclude from code signing?**

Exclude eight files. The partner-built Zoom plugin's troubleshooting guide for the Windows Meeting SDK (in anthropics/knowledge-work-plugins, based on SDK v6.7.2.26830) marks these as protected and says not to re-sign them:

- `CptControl.exe`
- `CptHost.exe`
- `CptInstall.exe`
- `CptService.exe`
- `CptShare.dll`
- `zzhost.dll`
- `zzplugin.dll`
- `aomhost64.exe`

Five are executables and three are DLLs. Re-signing them, or adding a new signature to them, causes error code `105035` when the SDK runs, so skip them in the signing step of your build and deployment process.